Lena runs marketing for a travel-booking service and has a launch event planned. Her concern is that the company's Claude add-on might appear to the public the moment reviewers accept it, days before she is ready. In the Claude directory submission portal, approval and publication are separate steps. Anthropic's announcement of September 25, 2026 puts it this way: "Once approved, you decide when to publish your plugin in Claude." A plugin is a package of MCP connectors, Agent Skills, or both. Lena's developers can submit theirs, follow its review status in the portal, and, after approval arrives, hold it until the day the team chooses. The order is fixed, though: the choice of publishing time comes only after the plugin has been approved.